In the terminal, VS Code, JetBrains, the web and desktop applications alike, a Claude Code user can delegate work to a separate Claude instance by asking in natural language. Requests such as "Use a subagent to explore how authentication works in this codebase" or "Have a separate agent review this code for security issues" do the job. Anthropic calls this approach conversational invocation and describes it as the most flexible method of invoking subagents.